`aws_iam_role.anthropic` in the Enterprise Frontier Safeguards (EFS) Terraform setup file for Amazon S3 creates the five retained-data roles: ingest, read, maintenance, media-erasure and verify. Names combine a 20-character digest specific to the bucket with the role's key:

```hcl
name = "anthropic-efs-${local.role_digest}-${each.key}"
```

The trust policy allows `sts:AssumeRole` only for Anthropic's `anthropic-storage-broker-*` roles in Anthropic's AWS organization, with the matching `sts:ExternalId` and an `sts:SourceIdentity` from that role's allowed list. A second statement allows those callers `sts:SetSourceIdentity` for the same values.